**What happens after you hand over a big request**

Marcus manages a small logistics team and usually feeds an assistant one prompt at a time, copying each answer into the next. He wants to describe a quarterly report once and get it back finished. Claude Cowork, on paid Claude plans, is built for that. When he starts a task, Claude works through these stages:

1. It analyzes the request and creates a plan.
2. It breaks complex work into subtasks when needed.
3. It runs code and shell commands in an isolated environment on Anthropic's servers.
4. It coordinates several workstreams in parallel if that is appropriate.
5. It delivers finished outputs to the session, where Marcus can preview and download them.

He can see what Claude is planning and doing throughout, so he can steer it or let it run independently.